**Q: I think I found a scoring bug in `claude plugin eval`. One run scored 1.0, yet a grader under it says `passed: false`. A perfect score should mean every grader passed, right?**

That assumption doesn't hold in a two-arm run, and the result isn't a bug. A grader is a pass/fail check on what Claude produced. A two-arm run is one where Claude Code runs a case both with your plugin and without it, the second arm being the no-plugin baseline.

When a grader shows `passed: false` under a run that scored 1.0, that grader is excluded from the score by design. You can confirm this by looking at the grader's `scored` field, which is `false`. Its failure therefore didn't lower the run's score.